The spectrophotometry column set in the instrument-data-to-allotrope skill (Bio-Research plugin, Anthropic's knowledge-work-plugins repository) defines the standard headers for spectrophotometry data flattened from ASM JSON into a 2D CSV. Its eleven columns record the sample, wavelength, absorbance, pathlength, concentration, two ratios and the run metadata:

```
sample_id, wavelength_nm, absorbance, pathlength_cm, concentration,
concentration_unit, a260_a280_ratio, a260_a230_ratio,
analyst, measurement_datetime, instrument_serial_number
```